Morale seems low after a reorganization, and Mei, a chief of staff, wants to poll the engineers on how they feel, chase the ones who don't reply, and make sense of the answers.

The Windmill HR connector for Claude does this with pulse surveys, which its marketplace listing also calls pulses. Working in the Windmill platform, the connector can create and schedule pulses, send them instantly, nudge non-responders, and analyze results. Mei can schedule the survey for later or send it right away; one of the listing's sample prompts is "Send the engagement pulse to the engineering team now." A few days later she can ask Claude to nudge whoever has not answered, and then ask it to analyze what came back.